**How to test how far Claude can go**

To probe Claude's limits, open a fresh chat and select the most capable model available in the list. Then give it a difficult task in a single short prompt, leaving extra detail out, and look at how much it accomplishes. This 5-minute exercise is lesson 31 of the Claude Academy beta course AI Fluency for Scientists, named "Find the limit: try something you expect to fail."